**Office hours: "My nightly check never finds a restricted customer"**

*A developer runs a TypeScript job that looks for Anthropic restrictions and bans on Claude Platform user profiles, the per-customer records with `uprof_` IDs.*

**Developer:** The job skips any profile whose `updated_at` is unchanged. Is that safe?

**Instructor:** It isn't. When `enforcement_status` or `enforcement_actions` changes, `updated_at` isn't reliably touched, so a restriction or ban can open or end unnoticed. Save those two fields on each run and compare them with the next run's values.

**Developer:** Those two fields aren't in my responses at all. I tried the `enforcement_status[]` list filter and got a `400`.

**Instructor:** Those symptoms share a cause. Look at the `anthropic-beta` header. With `user-profiles-2026-09-04` or an earlier user profiles beta, both fields are omitted and that filter fails. Take out that beta, and leave any others in place.

**Developer:** I never added one.

**Instructor:** Some releases of the beta namespace add it for you. Replace `client.beta.userProfiles` with `client.userProfiles`. The Python equivalent is `client.user_profiles` instead of `client.beta.user_profiles`. C# and Go use `client.UserProfiles` instead of `client.Beta.UserProfiles`, and the CLI command is `ant user-profiles` instead of `ant beta:user-profiles`.

**Developer:** Part of our traffic runs on Claude Platform on AWS. Will the fix cover it?

**Instructor:** Not fully. Enforcement actions aren't always reported there. A profile might display an open action, or it might read `unrestricted` with an empty `enforcement_actions` while an action is open. Don't depend on those fields on that platform.